A cyclist who keeps her bikes in a narrow hallway wants a small piece to hold a wall rack a little further from the plaster. She owns a 3D printer but has no model of the piece, only an idea of it she can put into a sentence. 3D Print Designer, a plugin listed in the Claude marketplace on claude.com, is built for this case. She describes the part she needs, and she gets back a file for her printer in STL or 3MF format. The listing names a bracket, a box and a spacer as examples of parts to describe, and her piece is a spacer. To use it, she opens the 3D Print Designer page in the marketplace and chooses Add to Claude, then writes out what the part should be.